**Q: I'm new to this. When the Anthropic Terraform provider reads a role's permissions, what does the result look like?**

The data source for this is `anthropic_beta_rbac_role_permissions`, part of the public beta `anthropics/anthropic` provider. It returns a read-only attributes list named `items`. Each item has two read-only fields. `action` is a String naming the action that the permission grants on the resource, and `resource` is a set of nested attributes describing what the permission applies to. One item might pair the action `use` with a `connector_tool` resource, and another might pair `chat` with an `organization` resource. This output exposes the list:

```hcl
data "anthropic_beta_rbac_role_permissions" "example" {
  rbac_role_id = "<ID of the RBAC Role>"
}

output "items" {
  value = data.anthropic_beta_rbac_role_permissions.example.items
}
```